Whenever a subtitle-translation service scaled down, its agent lost the glossary terms it had just learned. The containers received a polite stop request, yet the Node process never acted on it usefully.

`EnvironmentWorker`, the SDK worker for self-hosted Claude Managed Agents environments, installs no signal handlers. Memory store changes upload on cancellation, so you must connect SIGTERM and SIGINT to cancellation yourself. In TypeScript, abort the `signal`:

```typescript
const controller = new AbortController();
process.once("SIGTERM", () => controller.abort());
process.once("SIGINT", () => controller.abort());
await new EnvironmentWorker({ client, workdir: "/workspace", signal: controller.signal }).handleItem();
```

In Go, cancel the context. In Python, cancel the task running `run()` or `handle_item()`. Then stop workers with SIGTERM and allow at least 30 s before any hard kill, so a stopped container still uploads its memory changes. A killed worker runs no teardown.